**Q: Our identity provider audience-restricts access tokens. Can Claude Desktop say which resource it wants when it signs in to our inference gateway?**

Yes, through `inferenceGatewayOidc.resource`. Claude Desktop v1.30096.1, released 2026-08-13, added this optional subfield for third-party (3P) deployments. When set, it sends an RFC 8707 resource indicator, a value that identifies the resource a token is requested for. The indicator goes out on gateway sign-in and again on token refresh. The subfield was added for identity providers like yours that audience-restrict access tokens, and because it is optional, other deployments can leave it unset.